**What unlinking does to customer billing**

Unlinking, which ends the connection between a customer's Claude organization and their user profile in your organization, cuts off Linked billing for that connection. New requests that bill the customer typically stop within about 10 seconds, and the timing is the same whoever performed the unlink. Anything already running completes, and the customer pays for it. The stop has no timer: it lasts until you exchange the code from a new approval. This behavior is part of Claude Platform OAuth, which is in beta and can change.